`anthropic_beta_environment` is the unified Environment resource of the Anthropic Terraform provider, covering both cloud and self-hosted environments. Its one required argument is `name`, a human-readable string. Six arguments are optional: `betas`, `config`, `deletion_protection`, `description`, `metadata` and `scope`. The `metadata` argument is a map of strings that holds user-provided key-value pairs.

```terraform
resource "anthropic_beta_environment" "example_beta_environment" {
  name        = "python-data-analysis"
  description = "Python environment with data-analysis packages."
}
```